Dwayne Nowak runs a small IT support team. One technician works in Claude Code, another builds a ticket-triage agent in Python with the Claude Agent SDK, and Dwayne has started two separate glossaries on the assumption that the products are built from unrelated parts.

One glossary can cover the core building blocks, because the Claude Agent SDK and Claude Code share the same underlying primitives: tools, sub-agents and hooks. In the Agent SDK's terms:

- A **tool** is a capability that the model chooses to call mid-turn.
- A **sub-agent** is a worker that the main agent spins up on demand; it has its own isolated context window and returns one answer.
- A **hook** is a callback that fires automatically on a lifecycle event, invisible to the model, and suits guardrails, logging or blocking.

Dwayne can write these three entries once and give them to both technicians.